A marketing copy tool's accountant asks which of last month's generations were charged to clients. The developer searches the saved Claude responses for a payer field and finds none.

Under Linked billing (beta, Claude API), which charges requests to a customer's Claude organization, no response says who paid. Record each request sent with `bill_to: "user_profile"` in your own logs when you send it. This Python SDK example calls Claude Opus 5.6 with the client's linked user profile and the beta header that `billing_policy` requires:

```python
import logging
import anthropic

client = anthropic.Anthropic()
profile_id = "uprof_01HV9Z"

logging.info("bill_to=user_profile profile=%s", profile_id)
message = client.beta.messages.create(
    model="claude-opus-5-6",
    max_tokens=1024,
    messages=[{"role": "user", "content": "Hello, Claude"}],
    betas=["user-profiles-billing-2026-10-01"],
    user_profile_id=profile_id,
    billing_policy={"type": "billing_policy", "bill_to": "user_profile"},
)
```

The log entries give the accountant a per-request list of what was sent as client-paid.